# Revealing a Tunnel's Connector Token in the Claude API

A tunnel in the Claude API's Tunnels API is run with a connector token, a secret string that must be handled as a credential. The endpoint named Reveal Tunnel Token is how a caller reads it:

```
POST /v1/tunnels/{tunnel_id}/reveal_token
```

The Tunnels API is in research preview. Every request to it needs the header `anthropic-beta: mcp-tunnels-2026-06-22`, and the API may change without a deprecation period.

Three properties explain how the endpoint behaves.

**The value is fetched live.** Anthropic does not store the connector token. Each call to Reveal Tunnel Token retrieves the value at the moment of the request.

**The value is stable between rotations.** Rotation means replacing a tunnel's token with a new one. A live fetch does not generate a fresh token, so calling the endpoint once or ten times for the same tunnel yields the same string until the token is rotated. Revealing and rotating are therefore different things: reading the token leaves it as it was.

**The method is POST.** The operation reads a value, which might suggest GET, but it is exposed as POST for a stated reason: so that the token does not appear in the access logs of intermediaries, the systems that sit between the caller and the API. A developer who writes a client for this endpoint should send POST even though nothing is being created.